`cloudDns` and `nodeLocalCache` are the two DNS values of the `gke` setting in the `cma-sandboxes` Helm chart for Claude Managed Agents (beta). `gke: {dns: cloudDns}` fits clusters on Cloud DNS for GKE, Autopilot included, whether or not NodeLocal DNSCache runs. `gke: {dns: nodeLocalCache, kubeDnsUpstreamIP: <address>}` fits kube-dns with NodeLocal DNSCache, the default on new Standard clusters. This command prints the address:

```bash
kubectl -n kube-system get svc kube-dns-upstream -o jsonpath='{.spec.clusterIP}'
```